An engineer forks her team's plugin catalog to try some changes and adds the fork to Claude Code. The fork carries the same name as the original catalog, which she added months ago. She isn't sure whether she now has two catalogs or has overwritten the first.

A catalog of this kind is a plugin marketplace, and the command that adds one is `claude plugin marketplace add`. Adding a marketplace under a name that is already taken by one from a different source replaces the earlier one. Claude Code 2.1.284 (September 28, 2026) improved the command to say when such a replacement happens and how to undo it.

She reads the command's output, sees that her fork replaced the team's marketplace, and notes the undo instructions for when her experiment is over.